Amara, who handles builds for a podcast network, is comparing the library versions in an older MCP server against a reference. She wants to know which packages belong at runtime and which are only for development.

The v1 Node/TypeScript MCP guide in the mcp-builder skill of Anthropic's anthropics/skills repository includes a package.json template with both lists. Runtime dependencies are `@modelcontextprotocol/sdk` ^1.6.1, `axios` ^1.7.9 for HTTP requests and `zod` ^3.23.8 for validation. Development dependencies are `@types/node` ^22.10.0, `tsx` ^4.19.2 and `typescript` ^5.7.2.

```json
"dependencies": {
  "@modelcontextprotocol/sdk": "^1.6.1",
  "axios": "^1.7.9",
  "zod": "^3.23.8"
},
"devDependencies": {
  "@types/node": "^22.10.0",
  "tsx": "^4.19.2",
  "typescript": "^5.7.2"
}
```

These versions apply to her server because it already depends on v1 of the SDK. The guide is for such projects only, and anyone building a new server is directed to the v2 guide.